**Structured outputs in place of a prefill**

Structured outputs, set through `output_config.format` in a Messages API request, make Claude's response follow a schema. They're the approach to choose when you want JSON that follows a schema without using a prefill (an `assistant` message placed last in `messages`). Such a request ends `messages` with a `user` message. This matters on models other than Claude 4.5 and earlier, because those models answer a prefill with a 400 error.